Three open bills from a hosting provider all sit near the amount that a controller's company paid on-chain last week. She wants to know why one of them is listed above the others.

Her list came from the fallback search of the `tres-invoice-bill-matching` skill in the TRES Finance plugin for Claude Code. Starting from a transaction hash, that search queries `erpBills` or `erpInvoices` and is used always for bills, and for invoices when TRES's backend offers zero suggestions. The skill has Claude rank the fallback set client-side, using three criteria in order. Amount proximity comes first. Date proximity comes second, with a preference for the most recent bill or invoice before the transaction. Name hits in the output of the `freeText` filter come third. A bill closer in amount therefore outranks a more recent one, and among equally close amounts the latest bill before the payment is preferred.